`serverService` and `serverEgressService`, under `egress.gateway`, name the server's two Kubernetes Services in a sandbox values file of self-hosted Claude Managed Agents. For deployments first installed on 0.15.0 or earlier, every sandbox values file with `egress.mode: gateway` must set them, or `helm upgrade` fails. When the server values file has `earlierNames: true`, add:

```yaml
egress:
  gateway:
    serverService: cma-onprem
    serverEgressService: cma-onprem-egress
```

Under `earlierNames: false`, the values are `cma-server` and `cma-server-egress`.